**Claude Slides**

Claude Slides is Anthropic's tool for building presentations. It makes on-brand decks from notes, reports, or an existing conversation, and it exports them to PowerPoint or PDF. Although presentations sit close to the work done in Claude Design, Claude Slides is a tool of its own. On Team and Enterprise plans it has its own setting, located in Organization settings > Artifacts.